**In my Python MCP tool I await `ctx.session.create_message` and return `result` right away. Is that how I should handle what comes back?**

Look at the content type first, then pull out the text. In Model Context Protocol (MCP) sampling, `ctx.session.create_message` asks the connected client to call Claude on the server's behalf and gives your tool the result. With `result` holding the awaited value of that call, a tool can finish like this:

```python
if result.content.type == "text":
    return result.content.text
else:
    raise ValueError("Sampling failed")
```

When `result.content.type` equals `"text"`, the generated text is in `result.content.text`, and the tool returns that. For any other content type, this code raises a `ValueError` with the message "Sampling failed".